Paying for the top personal subscription felt like the careful choice to a freelance developer building a donor-letter generator for a museum. The museum's API organization has an agreement under which prompts are not stored, and he figures his own paid plan gets the same treatment when he drafts templates in the desktop app.

Price tier makes no difference. Claude Free, Pro, Max, and Ultra are consumer plans, and all four are excluded from Legacy zero data retention (Legacy ZDR). The exclusion holds whether a customer uses Claude's web, desktop, or mobile apps, or Claude Code on that plan. Work that should fall under the museum's arrangement can go through the Claude Messages API with eligible features, or through Claude Code with API keys from the museum's Commercial organization, where enabling metrics logging lets usage statistics be retained.